**Is this Claude model still active?**

Suppose an application calls `claude-mythos-5-1` on the Claude API, and its maintainers notice that Claude Mythos 5.2 is now the current Mythos model. A newer model does not by itself tell them the standing of the one they use. What they need is the lifecycle status of Claude Mythos 5.1, which is Active (verification required). Claude Platform lists that kind of status for all Claude models, Claude Mythos 5.1 among them, on the page titled "Model deprecations" at https://platform.claude.com/docs/en/about-claude/model-deprecations.